Why would the stronger model recommend an approach that the faster one had already worked out? The maintainer of a literature-review agent sees this happen, and notices that the faster model had laid out its plan only in its thinking.

The agent uses Claude Platform's advisor tool (beta, header `advisor-tool-2026-03-01`), in which an executor model consults an advisor model during generation. The advisor reads a transcript made of the system prompt, the tool definitions, earlier turns and tool results, and whatever text the executor has written so far in the current turn.

Thinking blocks are the gap. An application shouldn't rely on the advisor seeing them, and a plan that appears only in thinking might not reach it. If the maintainer wants the advisor to weigh the plan, the plan belongs in the executor's text, which is part of the transcript.